**Q: My habit is to present the web view with the campaign URL and then hook up the message handlers. That matches what the Zoom plugin's virtual-agent skill describes for iOS, right?**

No, the order is the reverse. The iOS WKWebView lifecycle in the virtual-agent skill of the Zoom plugin for Claude says, at step three of seven, "Register message handlers before navigation." Pushing or presenting the webview controller with the campaign URL is step four, so the handlers are already registered by the time the controller appears with that URL. To follow the lifecycle, move your handler registration ahead of the push or present call, after you have added your user scripts.